About once a month, a transit engineer opens Claude Desktop on his office workstation and finds it asking him to log in to Claude for Government again. He uses it daily and has begun to suspect that updates are wiping his login.

The timing points to a built-in rule. With Claude for Government, Claude Desktop asks for a new sign-in once 30 days have passed since the person last signed in to it on that computer. This applies only if nothing ends the session sooner. Two limits can do so: the idle timeout, which expires a session after inactivity, and the maximum session length, which an agency or organization can set. If neither ends the session first, the 30-day prompt appears, and the engineer signs in again on that workstation.